**Q: I'm in-house and new to this. I assume I have to pick a "matter" every time before the closing-checklist skill will do anything?**

Not by default. The closing-checklist skill in Anthropic's corporate-legal plugin (claude-for-legal repository) checks `## Matter workspaces` in the practice-level CLAUDE.md. For in-house users the default for `Enabled` is `✗`, so the skill uses practice-level context and the matter machinery stays invisible.

Once matter workspaces are enabled, things change. With no active matter, the skill asks you to run `/corporate-legal:matter-workspace switch <slug>` or say `practice-level`. With one active, it loads that matter's `matter.md` for matter-specific context and overrides, and writes outputs to `matters/<matter-slug>/` under the plugin's config folder. Its instructions also say never to read another matter's files unless `Cross-matter context` is `on`.